**Symbolic links and repository folders on Claude Code self-hosted runners**

A session that pushes to a repository whose path is a symbolic link is refused earlier by a self-hosted runner at `--capacity 1`, following a change in Claude Code 2.1.328. That release also gave operators at `--capacity 1` a way to name the folder sessions use for a repository, replacing its path under the base folder, which can't be a symbolic link. The flag for this is `--repository-folder`.